Code that continues a cut-off response by ending its Claude API request with an assistant message can run on one Haiku model and fail with a 400 on the other. The technique is assistant-message prefill, and support for it depends on the version rather than on the Haiku name. The legacy Claude Haiku 4.5 (`claude-haiku-4-5`) accepts it. The current model that rejects it is Claude Haiku 5.5, which behaves in this respect like Claude Opus 5.5, Claude Sonnet 5.5 and Claude Fable 5.1.